Diego coaches clients online and wants his Zoom App to appear over his own video feed, sometimes across the whole frame and sometimes as a strip along the bottom. Camera mode in the Zoom Apps SDK Layers API overlays the user's own camera feed. The Layers API reference in the partner-built Zoom plugin of Anthropic's knowledge-work-plugins repository shows the full-screen version, with dimensions taken from the `zoomSdk.config()` result:

```javascript
const config = await zoomSdk.config({ /* ... */ });
await zoomSdk.runRenderingContext({ view: 'camera' });

await zoomSdk.drawWebView({
  x: 0,
  y: 0,
  width: config.media.renderTarget.width,   // Default: 1280
  height: config.media.renderTarget.height,  // Default: 720
  zIndex: 2
});
```

The `renderTarget` defaults to 1280 by 720, and camera-mode coordinates are raw pixels relative to it. For the strip, a partial overlay covers the bottom third of the camera:

```javascript
await zoomSdk.drawWebView({
  x: 0,
  y: 480,
  width: 1280,
  height: 240,
  zIndex: 2
});
```